**Q: When I edit a Claude Tag domain rule, I only send the fields I'm changing, right? So flipping `action` alone should be enough?**

The first half is right and the second is not. Update Bundle Domain, in the beta Claude Tag API, is a POST to `/v1/organizations/claude_tag/bundles/{bundle_id}/domains/{domain_id}`. It changes a Bundle Domain (an entry by which a Bundle allows or blocks requests to hosts), and the entry keeps its identifier. Any field you omit stays as it was, and that holds for fields inside `match` too.

Changing `action` is the exception. A request that changes it must also send `ports`, `methods`, and `path_patterns`, so sending `action` alone does not meet the requirement.